Each question sent to a dishwasher troubleshooting bot carries the same long service manual, and the developer suspects that repeated text can be billed more cheaply. Before changing any code, she wants to know the rate for each model she might choose.

The feature is prompt caching, which has its own rates for cache writes and cache reads. Those rates are published in the full price list on the Claude Platform Pricing page: https://platform.claude.com/docs/en/about-claude/pricing

She should look up every model by name, because the read price varies. Cache reads cost 10% of the base input price in general, 5% on Claude Opus 5.6, Opus 5.5, Sonnet 5.6 and Sonnet 5.5, and 2.5% on Claude Fable 5.2, Mythos 5.2, Fable 5.1 and Mythos 5.1. On Claude Opus 5.5, a read is $0.20 per million tokens, and prompts need at least 512 tokens to be cacheable.